**What to expect when a Zoom Meeting SDK app runs in Docker on Windows**

No user interface appears when a graphical Zoom Meeting SDK app runs inside a Windows container, even though such GUI applications are supported there. Before getting that far, the machine hosting Docker has to be Windows-based, since Windows containers require it. The partner-built Zoom plugin (anthropics/knowledge-work-plugins) attaches these two cautions to the Windows Server Core Dockerfile template in its Windows reference for the Meeting SDK.